Claude Science is an Anthropic product for research scientists. According to Anthropic's Claude Science product guide, it was built to handle a scientist's most analysis-heavy work and repetitive workstreams. The guide names three chores that Claude Science takes on: assembling pipelines, wrangling databases and iterating on figures. The stated aim of shifting these chores is that the scientist's own time goes to design decisions and to interpreting results.